The night before a deposition, a legal assistant must pull the right documents in the right order. The attorney also wants somewhere to keep a reminder that this witness gets irritable after lunch.

Two parts near the end of the `/deposition-prep` outline, from the litigation-legal plugin in Anthropic's claude-for-legal repository, cover these needs. The exhibit list is a four-column table:

```markdown
| # | Bates | Description | Used in section |
|---|---|---|---|
```

Each row gives an exhibit's number, its Bates identifier from the production, a description, and the outline section where it is used, so the assistant can match documents to topics.

The reminder belongs under "Notes for the attorney." That section holds anything the outline doesn't capture, such as witness demeanor notes and strategic calls to make in the moment.